Testing Zoom sign-in in his iPad app for choir rehearsals, Femi notices that his encoded strings contain plus signs, slashes and trailing equals signs. He wonders whether to clean them up.

The Swift example in the Zoom plugin's PKCE guide, from Anthropic's knowledge-work-plugins repository, does clean them. PKCE (Proof Key for Code Exchange) uses a random `code_verifier` and its SHA256 hash, the `code_challenge`. The example converts both from standard base64 to URL-safe form with three replacements: "+" becomes "-", "/" becomes "_", and "=" padding is removed.

```swift
let verifier = Data(buffer).base64EncodedString()
    .replacingOccurrences(of: "+", with: "-")
    .replacingOccurrences(of: "/", with: "_")
    .replacingOccurrences(of: "=", with: "")
```

Here `buffer` holds 32 random bytes. The challenge gets the same three calls after `Data(hash).base64EncodedString()`, where `hash` is the SHA256 digest of the already converted verifier.